**Q: Doesn't Claude Code refresh AWS credentials for Bedrock out of the box? If not, what do I configure?**

It doesn't by default. The setting that does it, `awsAuthRefresh`, is unset until you add it, so Claude Code doesn't refresh AWS credentials for you. The value is a string holding a shell command line:

```json
{
  "awsAuthRefresh": "aws sso login --profile myprofile"
}
```

You can put it in any settings file: user (`~/.claude/settings.json`), project (`.claude/settings.json`), local (`.claude/settings.local.json`), or managed. Once the key is set, Claude Code runs the command when its Amazon Bedrock credentials fail a check against STS, and then reads the refreshed `.aws` directory.